**A coworker told me "Claude on AWS" just means Amazon Bedrock. Is there anything else?**

There is a second option. AWS offers Claude through Amazon Bedrock and also through Claude Platform on AWS, and the two differ in who runs them. Anthropic operates Claude Platform on AWS, while Amazon Bedrock is a partner-operated platform. Bedrock additionally has two sets of documentation: Claude in Amazon Bedrock (`bedrock-mantle`) and Claude on Amazon Bedrock (`bedrock-runtime`). The names differ by one small word, so the identifier in parentheses is the clearer way to tell them apart. Feature availability and timing vary by platform, so look at the page for the AWS offering you plan to use.